**Q: I added a cross-account Bedrock upstream to the Claude apps gateway for one special model. Only people asking for that model will touch the other account, yes?**

Not by default. An Amazon Bedrock upstream with `assume_role` (Claude Code v2.1.281 or later) is open to every developer the gateway admits unless it has a `groups` list. To limit which models a developer can use, set `availableModels` in a `managed` policy, the gateway's managed settings by identity provider group.

A request for a built-in model name can also still reach this upstream, and the gateway signs it with the same assumed role. For that reason, list the upstream last in `upstreams` unless its AWS account should serve those built-in models as well.